**What Claude Code needs to keep working on a GitHub pull request**

To follow up on a GitHub pull request from your session, Claude must be able to commit, push, and use a GitHub CLI that is installed and signed in. In command terms, that means `git commit`, `git push`, and `gh`. Claude Code calls this follow-up work a watch, and either `/steward` or the end of a `/ship` review starts it. An outdated CLI is reported as `this gh is too old for a watch`. Updating to 2.63 or newer and typing `/steward` is the fix.